Ahmed's search over a community theater's volunteer handbook works well: a question about usher duties returns the right paragraph. Volunteers, though, want an answer to what they asked, not a raw excerpt to read through.

He is missing the last step of retrieval-augmented generation (RAG). In the pipeline from Claude Academy's "Building with the Claude API" course, step 6 takes two things: the user's question and the most relevant text chunk that the vector database search found. They are combined into one prompt, and that prompt is sent to Claude for a response. The chunk was retrieved by semantic similarity, meaning its embedding was the closest match to the question's embedding, and it now serves as context for an accurate response. Ahmed adds code that places the volunteer's question and the usher paragraph in a single prompt, then shows Claude's reply.